Signing in with `/login` in Claude Code is how a machine enrolls in Trusted Devices, because enrollment is built into the sign-in. This matters when an organization has enabled Trusted Devices and a user wants Remote Control, the feature for continuing a local Claude Code session from a phone, tablet or browser. On a machine that hasn't enrolled yet, Claude Code shows `Your organization requires Trusted Devices for Remote Control, but this device is not enrolled`.